**"The simulator isn't available while the full VM sandbox is required."**

Seeing this text in Claude Code Desktop on macOS means that you can't use the iOS Simulator pane, a public beta feature, and that Claude's simulator tools are off as well. This differs from `disableMobileSimulatorTools`, which blocks Claude's tools but keeps the pane open to your own taps. The cause here is a policy key set by your organization, `requireCoworkFullVmSandbox`, and the simulator returns only after your administrator removes that key.